**`isError: true` in a TypeScript Claude Agent SDK tool result**

`isError: true` marks the value returned by a custom tool handler as a failure. It sits beside the `content` array, which holds a text block explaining the problem. With the flag set, Claude can tell the user what went wrong rather than treat the failure as a normal result. A unit converter sets it when its lookup `fn` finds no function for the requested pair of units:

```typescript
if (!fn) {
  return {
    content: [
      {
        type: "text",
        text: `Unsupported conversion: ${args.from_unit} to ${args.to_unit}`
      }
    ],
    isError: true
  };
}
```